`user_profile_billing_not_authorized` doesn't always indicate a lasting problem in Linked billing, which is in beta on the Claude API. A connection between a customer's Claude organization and your user profile can need about 10 seconds after the code exchange before it works. If your first customer-billed request gets this code inside that window, wait for the 10 seconds to pass and resend it. A refusal that continues afterward needs its own fix.